# Model exam answer: "Explain why leaving Amazon Bedrock is more than a URL change"

*Question.* A colleague claims that moving to Claude Platform on AWS means editing one hostname. Assess the claim.

*Answer.* The claim is wrong, although how wrong depends on the starting point. The base URL does change, but so do the SigV4 signing context, the API format, the model IDs, the SDK client and its package, the streaming format, the request headers and region availability. SigV4 survives as a supported way to sign requests.

Bedrock offers Claude through two integrations. Claude in Amazon Bedrock, called `bedrock-mantle`, answers at `bedrock-mantle.{region}.api.aws` and exposes the Messages API under `/anthropic/v1/messages`. A team starting there keeps its request bodies, because they are in Messages API format already. Claude on Amazon Bedrock, called `bedrock-runtime`, answers at `bedrock-runtime.{region}.amazonaws.com` through InvokeModel and Converse. A team starting there has a further task: converting request and response shapes to the Messages API.

The colleague also overlooks a change outside the code. Neither Bedrock integration asks for an Anthropic organization. Signing up for Claude Platform on AWS creates a new one, and a company that already has an Anthropic organization can't convert it for this purpose.

Deployment planning is affected too. For either Bedrock integration, the usable regions are those on the Amazon Bedrock regions list that AWS documents. Claude Platform on AWS covers all AWS commercial regions, so a team should redo its region choice against that scope.